Fresh context makes a reviewer less biased and keeps it free from the influence of the main agent's reasoning, according to the Claude Code team. For that reason the team advises bringing in a second agent for code reviews when running loops, meaning agents that repeat cycles of work until a stop condition is met. Two tools can fill the reviewer role: Code Review for GitHub, or Claude Code's built-in `/code-review` skill.